**Pasted URLs and firewall patterns fail validation**

An engineer at an online store copies addresses from a browser and patterns from a firewall config to control where a product research agent browses. Claude Managed Agents (beta header `managed-agents-2026-04-01`) rejects them with a 400 `invalid_request_error`, because the `allowed_domains` and `blocked_domains` lists on its web tools expect plain hostnames. Four forms fail:

- A scheme, as in `https://example.com`
- A port, as in `example.com:443`
- A wildcard, as in `*.example.com`
- A path on a `web_fetch` domain, as in `example.com/*`

All four should be rewritten as `example.com`. The wildcard is unnecessary, since a listed domain already covers its subdomains. The corrected Python entry for the agent toolset's `configs` is:

```python
{"name": "web_fetch", "allowed_domains": ["example.com"]}
```